**Annotated script: preparing a host to verify two organizations' logs**

This Bash script sets up `axt-verify`, the open-source tool from github.com/anthropics/axt-verify that checks that no Access Transparency event was removed or altered once committed to an organization's transparency log. The log is a beta feature of Access Transparency on Claude Platform, available to eligible customers.

```bash
# (a) once, and again for each upgrade
go install github.com/anthropics/axt-verify/cmd/axt-verify@latest

# (b) in the scheduled job
export ANTHROPIC_COMPLIANCE_ACCESS_KEY="<parent Compliance Access Key>"

# (c)
for org in "$CHILD_A_UUID" "$CHILD_B_UUID"; do
  axt-verify --org "$org" --state "/var/lib/axt-verify/$org.state" run
  echo "$org exit status $?"
done
```

**(a)** Installation needs Go 1.27 or newer and produces a single binary, which runs on infrastructure you control. The binary already holds one or more log signing keys from Anthropic's published key fingerprints, so it never asks the API which key to trust. Upgrades are therefore part of operating it: when Anthropic rotates a key, install the release carrying the new key on the switch date.

**(b)** The environment variable is the only way to supply the Compliance Access Key. Flags and files are never consulted.

**(c)** An invocation verifies one organization. With a parent-organization key, each child gets a separate `--org` and a separate state file, as the loop arranges. Schedule parts (b) and (c) at least once a day, or hourly.

Each invocation prints a report with the log's origin, the tree size and root hash of the signed checkpoint that it verified, and the tree size from which the append-only check began. It also counts events as Verified, Pending, Not logged or Failed. Verified means that a leaf rebuilt from the served event is committed at that event's index in the signed log. Adding `--json` emits the same report as one JSON object per line.